A freelance developer is adding a Claude question box to a yoga studio's website. The material is a two-page list of class times and cancellation rules. She has read about systems that slice documents up and search them, and she is about to start building one.

That design is Retrieval Augmented Generation (RAG), in which documents are split into chunks and only the relevant chunks go to Claude. It is not always necessary. Sometimes putting everything into one prompt works fine, and a short document like the studio's is a candidate for that. The decision depends on whether the technical overhead of implementing chunking, search and retrieval makes sense for the particular application. With content too large for a single prompt, or with speed and cost pressure across many queries, RAG can become essential.